**How many people at Travelers actually have access to Claude?**

Nearly 25,000 employees, according to Anthropic's customer case study on Travelers, titled "Deepening risk expertise through AI." The case study lists that figure as one of its two headline results, describing it as the number of employees with Claude assistants. The number was not reached in one step: Travelers began in January 2026 with nearly 10,000 engineers, data scientists, analysts and product owners, and access grew from there to the nearly 25,000 total. The other headline result in the same case study is a 50% reduction in time to merge code.